**Wording a conditional request to consult the advisor**

A reminder can name the circumstances that warrant advice instead of demanding a call outright. One such wording reads: "You have not consulted the advisor yet. If the task has a non-obvious design decision or a failure mode you haven't ruled out, call advisor now before committing to an approach." The word `advisor` matches the name of the tool. This is the example mid-conversation nudge for the advisor tool, a beta Messages API feature through which an executor model such as Haiku consults a higher-intelligence advisor model. Omit it if your system prompt already asks for sparing advisor use.